Choosing among supplier bids belongs to the buyer in the claude-for-manufacturing plugin, and the `supplier-quote-request` skill only writes the choice down. A recommendation from the skill does not count as the decision and is never stored as one. Once the buyer names the bid they picked, the skill writes a single record for that sourcing event, which the supplier-bid contract names the selection record.